Project memory in Claude Desktop on third-party (3P) is not always visible to that project alone: in version 20.10192.0 or later, sessions outside a project can read its notes by default. Claude tab sessions inside the project both read and update them. The notes are Markdown files, with one folder per project, at `local-agent-mode-sessions/.../spaces/<projectId>/memory/` in the application-data directory.